# Briefing for supervising attorneys: the client-letter skill

**What it is.** The client-letter skill belongs to the legal-clinic plugin in Anthropic's claude-for-legal repository. Students in law school clinics use it for routine client correspondence built from templates.

**The status of its output.** What the skill produces is a student draft for your review, not a final letter. It warns that sending has legal consequences for the client and may constitute legal advice or communication on the client's behalf. A licensed supervising attorney therefore reviews, edits and signs off before the letter leaves the clinic, and the skill's instruction is direct: "Do not send without supervisor approval."

**The gate.** Because the skill classes sending a client letter as a consequential action, it ties sending to the plugin's supervision workflow. That workflow is described in the `## Supervision style` part of `~/.claude/plugins/config/claude-for-legal/legal-clinic/CLAUDE.md`. The Part 0 role check backs it up by confirming that the clinic setup is owned by a licensed supervising attorney. Every letter clears review before leaving the clinic.

**The effect of the chosen style.** Whether a routine letter triggers a flag depends on the supervision style the professor selected. With lighter-touch, routine letters go out after student review and skip the queue step. With formal queue, even routine letters wait in the queue.

**Readers it never writes to.** The skill writes nothing addressed to opposing counsel or to a court. Those are a different audience, and a student who needs such a document uses a different skill: `/draft` or `/status court`.